Marisol runs a two-van landscaping business and wants to know what to pay toward this quarter's taxes, but she hasn't matched her bank activity to her books in weeks. The `tax-prep` skill in Anthropic's small-business plugin (GitHub repository anthropics/knowledge-work-plugins) handles both halves of that job as a two-link chain.

The first link is the `month-end-prep` skill, which confirms that the books are closed and reconciled. The second link is the `tax-season-organizer` skill, which works from those closed numbers. It either calculates the quarterly estimated payment or builds the year-end 1099-NEC list and accountant packet, depending on the mode. For Marisol, the reconciliation comes first and the quarterly estimate follows from its results. The tax math is US federal, the output is prep material for a CPA, and nothing is filed.